Teammates who want to follow a task that a colleague gave Claude in a Slack channel only need to read the thread. A checklist appears there as the work advances, showing which steps are finished and which are under way, and the channel can see the whole exchange. This running, shared view of progress is how Claude Tag operates, the product on Team and Enterprise plans that lets people mention `@Claude` in Slack channels.